Violating the code of conduct or ceasing to participate for a sustained period can cost a contributor their role in the Model Context Protocol (MCP) project, even when they have not chosen to leave. The role may be revoked after appropriate review processes have been followed. The MCP Contributor Ladder calls this involuntary removal. That ladder is SEP-2148, dated 2026-01-15, a Final proposal kept as a historical record that omits changes made after finalization.